**Q: Updated to Claude Code 2.1.287 and now one MCP server won't connect. Fix?**

Add this to that server's MCP config entry:

```
"bareElicitationCapability": true
```

That is the remedy Anthropic's changelog gives for a server that no longer connects after the update. It comes with a feature added in Claude Code 2.1.287: URL prompts from MCP servers on the 2025-11-25 protocol. A URL prompt is a server pointing you to a URL, for example so that you can sign in. The setting belongs in the entry of the server that stopped connecting, and the changelog suggests it only for that case.